A Claude Managed Agents (beta) session transcript stays in place until you delete it, because a session, the running instance of an agent in an environment, is a stateful resource. You keep control of that data: the API lets you delete sessions whenever you choose. Uploaded files follow their own path. They are deleted separately from sessions, also through the API and also at any time.